`modelPreferences` is an object in the `params` of a Model Context Protocol (MCP) `sampling/createMessage` request, the message a server uses to ask a client for a model generation. It can hold `hints`, an array of objects that each give a model `name`, and three numeric fields: `costPriority`, `intelligencePriority` and `speedPriority`. The Sampling feature is deprecated as of protocol version `2026-07-28`.

```json
{
  "hints": [
    {
      "name": "claude-3-sonnet"
    }
  ],
  "costPriority": 0.3,
  "intelligencePriority": 0.8,
  "speedPriority": 0.5
}
```